Restoring access to an already linked cloud account, after a refresh reports “Couldn’t verify access”, means running the setup again in the Verification Portal for Claude Platform. You identify the same account, carry out the setup shown, and click **I’ve granted access** followed by **Verify**. For Google Cloud, ignore the number listed for the project and type the project ID. The procedure starts on the **Linked accounts** page with the **Link account** button.